The `comments` skill in the regulatory-legal plugin of Anthropic's claude-for-legal repository adds a step when a decision on a regulatory comment period is logged as "filing". After updating the tracker, it prompts for a filing deadline reminder. The reminder date is the comment deadline minus 5 business days, and that margin is there for internal review. The prompt is conditional on the "filing" decision.